Hannah teaches economics and wants last term's claude.ai conversations inside Claude Desktop on third-party (3P). The import wizard stops her with "The import can't start until a one-time download finishes", and she can't tell whether the download is still going or has already failed.

The same action covers both cases: wait a few minutes, then run the import again. The file in question is the Claude CLI binary, the helper program through which Claude Desktop runs claude.ai imports and conversations. If the download was running when the message appeared, it continues afterward, so the few minutes give it time to finish. If the download failed, running the import again retries it. Should the message come back after that second attempt, Hannah's next step is to ask her administrator for help.